The first time an AWS account calls a given Claude model in Amazon Bedrock, that call can begin a subscription to the model through AWS's store, AWS Marketplace. The account must have a payment method for Marketplace purchases, and the caller's permission set (the policies that define what their role may do) must carry three extra permissions. They matter only for each model's first use and can be taken out once all the subscriptions the account needs have completed. The three are:

- `aws-marketplace:Subscribe`
- `aws-marketplace:Unsubscribe`
- `aws-marketplace:ViewSubscriptions`